Twenty-one tools appear on one plugin's page in the Claude marketplace: nine for processes, four for artifacts and eight others. Those eight are the single-word `search` and `fetch`; three `list_` tools, `list_users`, `list_sessions` and `list_accessible_workspaces`; `get_capture_stats`; and two agent builder tools, `get_agent_builder_resource` and `get_agent_builder_instructions`. The plugin with this tool set is Within, whose tagline is "Explore your org's processes".